**Q: I'm scheduling our EFS storage rollout on S3. Is there anything that depends on another team and should be requested first?**

Yes, possibly a change to your AWS organization's policies. Customer-owned storage for Enterprise Frontier Safeguards (EFS, in beta) needs an exception for Anthropic's AWS account when, and only when, a resource control policy (RCP) denies AWS STS actions to principals outside your AWS organization. Without such an RCP, you skip the change.

Another team often makes this edit, so ask for it early. If the RCP exists and you skip the exception, **Test setup** in the Claude Console's **Connect storage** dialog fails at the IAM roles and shows several failed checks. Running **Test setup** is also how you confirm that the change worked.